**The `computer-use-2025-11-24` beta**

`computer-use-2025-11-24` is the beta that the earlier computer use tool on the Claude API, `computer_20251124`, needs. That tool is declared with `name: "computer"` plus `display_width_px` and `display_height_px`, and Claude places the requested action in `input.action`. It keeps working only on the models and platforms that offer it. The dimensions below are example values:

```json
{
  "type": "computer_20251124",
  "name": "computer",
  "display_width_px": 1280,
  "display_height_px": 800
}
```